# Worked example: one developer, two workspaces in the ant CLI

A developer uses the `ant` CLI for the Claude API against one workspace every day, under the profile `default`, and now wants to list models from a second workspace. A profile is the named entry under which the CLI stores a sign-in.

The existing sign-in can't serve both. A token issued by an interactive `ant auth login` is scoped to one workspace at most, so the second workspace gets a sign-in and a profile of its own:

```bash
ant auth login --profile other-ws
```

The developer picks the second workspace in the browser. Adding `--workspace-id` with the workspace's ID would skip that picker.

Signing in had a side effect: `other-ws` is now the active profile, the one that commands use when they name none. Daily work belongs on `default`, so the developer restores it:

```bash
ant profile activate default
```

With no API key or token in the environment, a single command can reach the second workspace in either of two ways, and the commands after it continue on `default`:

```bash
ant --profile other-ws models list
ANTHROPIC_PROFILE=other-ws ant models list
```

Suppose the developer mistypes the profile name. In the latest version of `ant`, with no key or token piped to the command, a `--profile` value naming a profile that doesn't exist makes the request fail. The same typo in `ANTHROPIC_PROFILE` fails too, except when `ANTHROPIC_API_KEY` or `ANTHROPIC_AUTH_TOKEN` is set.

To confirm the final state, the developer runs `ant auth status`, which prints the active profile, and reads the `(active)` rows for the winning credential source and workspace.